Eight skills make up the "What's included" list of a TechWolf plugin for thought leadership content on the Claude plugin marketplace. Idea generation falls to `brainstorm-linkedin` and `brainstorm-opinion`. Writing is handled by `write-blog-post`, `write-linkedin-post` and `write-opinion`. Reviewing engagement belongs to `analyze-performance`, creating a new studio belongs to `setup-content-studio`, and `content-studio` is the entry point. The plugin that bundles all eight is Content Studio.